To see which retriever is supplying the results of a hybrid search, the Claude Cookbook's contextual retrieval guide (September 13, 2024) credits a full point to a method that alone found a chunk and half a point to each method when both did. If a top 10 holds four semantic-only chunks, one BM25-only chunk and five shared chunks, the totals are 6.5 and 3.5. Per-result flags `from_semantic` and `from_bm25` sit beside `chunk` and `score`. The Python function `retrieve_advanced` hands all of this back:

```python
return final_results, semantic_count, bm25_count
```